**One line added to a list of tool names**

An agent's system prompt enumerates what it can call, and an integration enabled mid-chat adds a name to that list. The request now carries a different `system` value than the one recorded in earlier reasoning signatures, which Claude API models with preserved thinking, Claude Mythos 5.1 included, treat as a mismatch. This is the hazard of routing calls through one generic dispatcher tool. The remedy, for removals as well as additions, is an untouched prompt plus a new message such as "You can now call X".